**Client authentication: required under either way of paying**

Client authentication has to be set up on a Linked billing app before the app can be published. The requirement holds for organizations with invoiced billing, which Anthropic invoices for API usage and which don't buy prepaid credits. Those organizations are excused from Anthropic's review, from proving a domain and from supplying a homepage, but the exemptions don't extend to client authentication. Linked billing is a beta feature of Claude Platform OAuth, and its behavior can change.